**A reachable MCP endpoint that Claude says it can't reach**

A developer can confirm that an MCP (Model Context Protocol) endpoint answers requests and still see "Couldn't reach the MCP server" when adding it as a connector in Claude. The wording suggests a network problem, but the cause can lie elsewhere. If the server demands authentication, Claude first has to locate its authorization details, and only then can the connection be made. That preliminary lookup is called OAuth discovery, and its failure can produce this same message.